An archived agent will be missing from a plain request that lists Claude Managed Agents on Amazon Bedrock, because the beta List Agents endpoint excludes archived agents unless asked for them. A caller who wants them in the response has to opt in on the request. The switch for this is the boolean query parameter `include_archived`, which is false by default and must be sent as true.

```
GET /anthropic/v1/agents?include_archived=true
```